**Q: My assumption is that a plugin built for Cowork is locked to Cowork and can't be used anywhere else. Is that right?**

No. Anthropic describes plugins as "simple, portable file systems that you own," and says they work across Cowork and anything built on the Claude Agent SDK. So the customer owns the plugin, and its use is not limited to Cowork. According to Anthropic's February 24, 2026 announcement, this portability makes it easy to create private plugin marketplaces across teams and with industry experts. As for what a plugin does, Anthropic says plugins turn Claude into specialized agents for every role and department.